**Q: All the working capital "days" metrics in the 3-statement-model skill divide by revenue, don't they?**

Only DSO does. In the formula reference for this skill, in the model-builder plugin of Anthropic's anthropics/financial-services repository, days sales outstanding (DSO) divides accounts receivable (AR) by revenue. Days inventory outstanding (DIO) and days payable outstanding (DPO) divide inventory and accounts payable (AP) by cost of goods sold (COGS). All three multiply by 365.

```
DSO = (AR / Revenue) × 365
DIO = (Inventory / COGS) × 365
DPO = (AP / COGS) × 365

Net Working Capital = AR + Inventory - AP
ΔWC = Current NWC - Prior NWC
```

Net Working Capital (NWC) adds AR and inventory and subtracts AP, and its change, ΔWC, is the current period's NWC minus the prior period's.